"Why are we caching the same chat twice?" asks the owner of a museum guide app. Visitors hold long conversations, and whenever Claude refuses a question, the app sends the whole thread to a second model.

Fallback credit on Claude Platform addresses this cost. A refusal can carry a credit token in `stop_details.fallback_credit_token`. When the retry on another model sends that token, the retry is billed at cache read prices, so the developer does not pay to cache the conversation a second time. The cache read price differs by model, so no single figure describes the saving.

The feature is in beta, lists supported models such as `claude-opus-5-5`, and needs the header `fallback-credit-2026-07-01`. In the Python SDK:

```python
retry = client.beta.messages.create(
    model="claude-opus-4-8",
    max_tokens=1024,
    cache_control={"type": "ephemeral"},
    messages=messages,
    fallback_credit_token=response.stop_details.fallback_credit_token,
    betas=["fallback-credit-2026-07-01"],
)
```

Most retries redeem the token the first time, although the API can reject one with a 400 error.